**Reducing data before Claude reads it**

Whatever enters Claude's context on the Claude API is billed as input, whether or not the task needed it. A family of techniques shares one idea: do the narrowing upstream, so that the model receives the result of a reduction and never sees the raw material. They differ in where the narrowing happens.

**In the tool's interface.** The developer controls what a tool returns. A narrow accessor such as `get_policy(claim_id)` hands back the one record requested, while `get_all_policies()` dumps everything. Tools that return lists should take `limit`, `fields` and `date_range` parameters so that a call can ask for less.

**In code that chains calls.** Some tasks need several tool calls in sequence where only the last output matters. Programmatic tool calling runs such a chain from code, and only the filtered result reaches the context. Its documentation reports 24% fewer input tokens on agentic search benchmarks, together with a higher score. The technique fits chains whose intermediate results don't matter.

**In the fetch step.** Web pages arrive wrapped in boilerplate. The web fetch tool offers dynamic filtering, which keeps that boilerplate out of the context.

**In a sandbox.** A large table or artifact need not be pasted into the prompt. With the Files API plus code execution, the file is mounted, Claude computes on it in the sandbox, and the answer alone comes back. This option has a clear exception: when there is nothing to extract or compute, the sandbox round-trip adds tokens and should be skipped.

Each technique should be validated against the project's eval. A smaller input is not automatically a cheaper task, because the model may spend discovery turns fetching what it previously read inline.